**From 2,473 to 51,744 input tokens in one step**

Input usage jumped from 2,473 tokens to 51,744 tokens between two consecutive Claude API responses once eight sets of expense records reached `claude-sonnet-4-6`. The smaller figure belongs to the turn where the model asked for Q3 expenses of employees ENG001 through ENG008 with the mock `get_expenses` tool, and the larger belongs to the turn right after it. These numbers were recorded with ordinary tool calling, not with code-driven calls, in the Python tutorial that the Claude Cookbook published on November 24, 2025 under the title Programmatic tool calling (PTC).